**LangSmith vs. Braintrust: does my choice decide whether I get Claude traces at all?**

It doesn't, because both are partner destinations for Claude OpenTelemetry traces. LangSmith is an agent engineering platform, and Braintrust is an active observability platform for agents. What affects the spans you see is the kind of tracing you set up. API tracing, from the Claude API, adds each model run within a request, Managed Agents turns, and server and MCP connector tools that the API runs. SDK tracing, from the Anthropic SDK, adds client tools run by the tool runner and tools in a self-hosted sandbox. Setting up both shows a request's SDK and API spans in one trace.